Marcus is a technical writer asked to review the wording in a colleague's chatbot code. One function is labelled only "Gets customer", and he wonders how much more it should say.

That label is the `description` field of a client-side tool, a function that the developer declares to the Claude API so that Claude can request it. The Claude Cookbook's Python customer service agent recipe (April 3, 2024) offers a pattern: each description states what the tool does and then what it returns. For `get_customer_info` it reads:

```python
"description": "Retrieves customer information based on their customer ID. Returns the customer's name, email, and phone number."
```

The `cancel_order` tool follows the same two-part form: "Cancels an order based on the provided order ID. Returns a confirmation message if the cancellation is successful." Marcus rewrites his colleague's label as an action sentence followed by a "Returns" sentence.